A tutoring product runs its lesson planner on `claude-opus-5-6` and its quick homework helper on `claude-haiku-4-5-20251001`. Both draw from the same library of several hundred functions. The developer wants each model to look functions up as needed, but fears the older model will need a separate home-made solution.

No split is necessary. The tool search tool on Claude Platform, which lets Claude discover and load tool definitions on demand, is available on Claude 4.5 and later models. That holds for both variants: Regex (`tool_search_tool_regex_20251119`), where Claude writes regex patterns, and BM25 (`tool_search_tool_bm25_20251119`), where Claude writes natural language queries.

Supported models include `claude-haiku-4-5-20251001`, `claude-opus-4-5-20251101`, `claude-sonnet-4-6`, `claude-sonnet-5-6` and `claude-opus-5-6`. The developer can put either search variant in `tools`, mark library functions with `defer_loading: true`, and use that setup with both of the product's models.